**single-cell-rna-qc: next steps after QC**

The single-cell-rna-qc skill, part of the bio-research plugin in Anthropic's knowledge-work-plugins repository, performs quality control (QC) on single-cell RNA-seq data and then lists the analysis steps that typically follow. There are five entries, in this order:

- ambient RNA correction
- doublet detection
- normalization
- feature selection and dimensionality reduction
- clustering and cell type annotation

The skill presents these as typical downstream steps under the heading "Next Steps After QC".